**Q: Can someone show a working config that keeps Claude Code out of build output and vendored code? Also, why do examples end in `/**/*` and not just `/**`?**

This `.claude/settings.json` blocks build artifacts, generated files, and a vendored SDK with `Read` deny rules:

```json
{
  "permissions": {
    "deny": [
      "Read(./**/dist/**/*)",
      "Read(./**/build/**/*)",
      "Read(./**/*.generated.*)",
      "Read(./**/vendor/**/*)"
    ]
  }
}
```

The ending is deliberate. A directory pattern that finishes with `/**/*` covers everything inside the directory while leaving the directory itself uncovered. Claude can therefore still list it or change into it, for example with `ls dist` or `cd build`. Note that these relative patterns anchor at the session's current working directory, and that `.claude/settings.json` isn't inherited from parent directories.